**Comparing the Three Ways to Get Pyright for pyright-lsp**

A developer who uses Claude Code on a project of `.py` or `.pyi` files is working with the two extensions that Anthropic's pyright-lsp plugin supports. The plugin is built around Pyright, a Python language server, and its README gives three commands for installing Pyright. They differ in the installer used and in the note attached to each.

| Installer | Command | What the plugin's README says about it |
|---|---|---|
| npm | `npm install -g pyright` | Listed first, described as a global install |
| pip | `pip install pyright` | Listed second, with no further remark |
| pipx | `pipx install pyright` | Listed third, marked "recommended for CLI tools" |

All three commands ask for the same package name, `pyright`. That matches how Pyright is distributed: a package called `pyright` is published on npm, at https://www.npmjs.com/package/pyright, and a package with the identical name is published on PyPI, at https://pypi.org/project/pyright/.

Only the npm command carries a flag, `-g`, and it is the one the README describes as installing Pyright globally. Only pipx carries a recommendation, and it is worded for CLI tools, meaning command-line programs. The order of the list and the recommendation thus point to different options, since npm comes first while pipx is the one called recommended.

Whichever installer is chosen, the project's GitHub repository is the same. It is `microsoft/pyright`, which is separate from `anthropics/claude-plugins-official`, the Anthropic repository that holds the pyright-lsp plugin.